Lacking an eval, a Claude API project has nothing to check a lower `effort` setting or a cheaper model against. The cost workflow, `/claude-api cost-optimize`, includes a minimal eval recipe, and a project that wants more uses `/claude-api build-eval`. After that, a team content with its ranked shortlist lets the validation step measure those levers. A team that prefers an independent search sets the goal "Cut cost per request" in `/claude-api hillclimb`.